**Two-line answer test in the Claude latency cookbook**

The two-line answer test in the November 2026 Claude Cookbook on latency optimization had Claude decide the same insurance claim in two ways through the Claude API. A free-form write-up took 46.4 seconds and 4,913 output tokens, of which 2,083 were thinking. Asking for exactly two lines, a decision and a one-sentence reason, took 4.9 seconds and 433 output tokens, of which 296 were thinking. The shorter requested answer thus brought shorter reasoning too. Because service conditions affect latency, a rerun may produce other numbers.